**Worked example: separating a new product's usage from everything else on Claude Platform**

A team has been sending all its Claude API traffic through the default workspace, the one that every Claude Platform organization has. The team is now launching a chatbot and wants the chatbot's numbers on their own.

Its first idea is to rename the default workspace after the chatbot. That fails, since the default workspace cannot be renamed, and it cannot be archived or deleted either. The team creates a new workspace instead, which is a standard pattern: a workspace for a specific project or product has its usage and costs tracked separately. Suppose the new workspace's ID is `wrkspc_01JwQvzr7rXLA5AGx3HKfFUJ`.

Usage and costs by workspace come from the Usage and Cost Analytics API. In the Python SDK the call sits under `client.beta`. This script adds up the daily buckets:

```python
import anthropic

client = anthropic.Anthropic()

rows = client.beta.organization.analytics.usage.list(
    starting_at="2026-09-01T00:00:00Z",
    ending_at="2026-09-08T00:00:00Z",
    time_bucket_width="1d",
    workspace_ids=["wrkspc_01JwQvzr7rXLA5AGx3HKfFUJ"],
    group_by=["workspace_id"],
)

total = 0
for row in rows:
    print(row.starting_at, row.group.workspace_id, row.usage.total_tokens)
    total += row.usage.total_tokens
print(f"Chatbot tokens: {total}")
```

Every row supplies three values that the script uses: `row.starting_at` for the start of the bucket, `row.group.workspace_id` for the workspace, and `row.usage.total_tokens` for the token count.

The older traffic remains visible as well. The Usage and Cost Analytics API reports the default workspace's usage and costs under that workspace's own `wrkspc_` ID, so the team can run the same script with that ID in `workspace_ids`. The legacy Usage and Cost API differs on this point and shows `null` as the default workspace's `workspace_id`.